The claude-code feature in Anthropic's repository anthropics/devcontainer-features works directly with containers that have nvm pre-installed. The feature, whose job is to install the Claude Code CLI globally, requires Node.js and npm to be available in the container. In a container where nvm is pre-installed, it uses the Node.js installation that already exists there.